A university IT desk is setting up an agent that chats with staff, answers their questions as they arrive, and updates help tickets along the way. The developer tries to write grading criteria for the finished result and gets stuck, because no single finished thing exists.

That difficulty shows which start the job needs. A Claude Managed Agents session, one run of the agent, begins with one of two kickoff events, never both. `user.define_outcome` with a rubric is the default for a single deliverable. `user.message` fits three other shapes of work:

- conversational sessions
- agents that answer a stream of questions or requests
- runs that change records in outside systems, such as tickets, without producing an artifact

The IT desk agent matches all three, so its sessions start with `user.message`, and no outcome is defined for each answer.